Under "No extra cost", the `/claude-api latency-optimize` workflow can still try a paid lever, meaning a latency change that costs money, on a Claude application. The limit covers total cost per task and not each change, so the lever may be paired with savings, such as a smaller model or fewer output tokens, that could bring the total back to today's cost or lower. Only the most promising pairings are tried, inside the approved testing budget. A pairing counts only if its measured total stays within the limit and quality holds; otherwise the lever is described with its price.